**Incident review (illustrative): a config reload that broke live conversations**

*Setup.* A coding assistant ran on the Claude API with `claude-sonnet-5-6` as the request model and `claude-opus-5-6` as the model of the advisor tool, the beta feature (`advisor-tool-2026-03-01`) that lets one model consult another. The service rebuilt `tools` from a shared config file before every request.

*First failure.* An engineer changed the advisor's `caching` value in the file, and open conversations began returning 400s. A change to the advisor's `caching` or `model`, like its removal, is an edit to `tools` that invalidates thinking blocks already in the history. The history-editing check that rejects such a request is enforced for every account on Claude Sonnet 5.6, as it is on Claude Opus 5.6, Claude Fable 5.2 and Claude Mythos 5.2.

*Second failure.* The on-call responder disabled the advisor entirely. That was another edit to `tools`, and it added a new cause: some conversations had just stopped with `pause_turn` while an advisor call was pending. A request without the tool returns a 400 while a call is pending, whether after `pause_turn` or with `tool_use` in the same turn.

*Option considered.* Setting `thinking.block_binding.prefix_mismatch_behavior` to `"drop_block"` (beta `thinking-binding-controls-2026-08-01`) avoids the thinking-block 400, but it has to be present on the edited request and on all requests after it.

*Fix adopted.* Each conversation now stores its advisor definition at creation and reuses it unchanged. `caching` is set once, and config changes that swap or remove the advisor apply to new conversations only.